**Code review: a Python helper that tells engineers how to start with the Claude API**

An internal chatbot answers the question "How do I get Claude API access?" with this Python function, which makes no API calls and only returns advice.

```python
def access_advice(plan, enterprise_eval):
    if enterprise_eval:
        return "Start a trial in the Claude Console."
    if plan == "Team":
        return "Claim your monthly API credits."
    return "Use the free tier, or buy any amount of credits."
```

**Comment 1, trial branch.** The Claude API offers no self-serve trial, so nobody can start one in the Console. A person evaluating the API for enterprise use contacts sales at claude.com/contact-sales about a trial.

**Comment 2, plan check.** Team is only one of three qualifying plans. Max and Ultra subscribers can also begin by claiming included monthly API credits, and this code would hide that option from them.

**Comment 3, fallback.** Both halves of the message are wrong. No free tier exists, and new accounts receive no free credits, so an engineer with no qualifying plan and no enterprise evaluation starts by purchasing credits. Purchases have a $5 USD floor and are made on the Claude Console's Billing page, which the message should name.

The revised version:

```python
def access_advice(plan, enterprise_eval):
    if plan in ("Max", "Ultra", "Team"):
        return "Claim the monthly API credits included in your plan."
    if enterprise_eval:
        return "Ask sales about a trial: https://claude.com/contact-sales"
    return (
        "Buy credits (minimum $5 USD) at "
        "https://platform.claude.com/spending/billing"
    )
```

The order of the first two checks is our team's preference. An engineer who fits both descriptions may use either route.